A service account is an identity in a Claude Console organization that represents a program instead of a person. Code acts as a service account in two cases: when it uses Workload Identity Federation, and when it uses a service account key. Service accounts sit in the Claude Console organization, the kind used for building with the Claude API, alongside members and Developer API keys.